A planetarium's Claude astronomy Q&A kiosk is tested on questions that range from naming planets to explaining redshift. The old prompt's confidence range is 0.58 to 0.74 and the new one's is 0.65 to 0.81. Because the ranges overlap, the developer is about to call it a tie.

That overlap does not prove equal performance. In the hillclimb state schema (v2), those ranges are unpaired `SplitScore` intervals (`ci_lo`, `ci_hi`), and they include the spread between easy and hard questions. A `PairedDelta` compares the two variants on each shared case and builds its interval over the per-case differences. Between-case variance cancels, which makes it the more powerful test, and it can be clearly non-zero while the unpaired intervals overlap.

The developer should read the variant's `paired` entry in `state.json` for that split and metric, where `significant` is true if the paired interval excludes zero.